**Code review: a coordinator for Claude Managed Agents (Python SDK, beta)**

The author wanted a lead agent, called a coordinator, that hands review work only to a cheaper stored agent, `reviewer`. The deployment is not on Amazon Bedrock, so the `multiagent_20261001` type applies. The submitted update was:

```python
multiagent = {
    "type": "multiagent_20261001",
    "subagents": {"type": "enabled", "predefined_agents": [reviewer.id]},
}
```

**Approved: placement.** The block is passed as the top-level `multiagent` field of `agents.update()`. That is correct, since a roster is never a `tools[]` entry. One member is well inside the limit of 20 entries in `subagents.predefined_agents`.

**Change requested: inline agents.** `subagents.inline_agents` is missing, so its default applies, and the default is on. The coordinator can define agents of its own, and those use the coordinator's model and full tool set, which defeats the purpose of listing a cheaper reviewer.

**Change requested: workflows.** Dynamic workflows, which run many-piece jobs as workflow runs, are also on here because nothing disables them. They need the same restriction, with the reviewer listed for runs. Stored agent `test_writer` and a `self` entry were added at the author's request. The revised block is:

```python
multiagent = {
    "type": "multiagent_20261001",
    "subagents": {
        "type": "enabled",
        "predefined_agents": [
            reviewer.id,
            {"type": "agent", "id": test_writer.id, "version": 4},
            {"type": "self"},
        ],
        "inline_agents": {"type": "disabled"},
    },
    "workflows": {"type": "enabled", "predefined_agents": [reviewer.id],
                  "inline_agents": {"type": "disabled"}},
}
```

The same block works in `client.beta.agents.create()` alongside `name`, `model`, `system` and `tools`.

**Change requested: session budget.** Sessions of an agent with workflows on should carry a budget. Pass `budget={"type": "limit", "max_list_cost": {"amount": "2500", "currency": "USD"}}` to `client.beta.sessions.create()`. The unit is cents, which makes this a $25 limit.